**Q: My ad uses a voiceover, so the person on screen never speaks. I'm guessing the story then has to come from how they look and move and what they hold. Does QuickDesign's guidance agree?**

It agrees. For voiceover commercials, where the on-screen model is not speaking, the QuickDesign skill's narrative-arc reference places the arc in gaze, posture and prop, not in mouth movement. The arc is the planned 3-beat storyline of open, reveal and close. One of the skill's perfume-promo examples shows how gaze can carry it: the subject looks off-camera in segment 1, slowly turns to lock eyes with the lens in segment 2, and holds the gaze with a slight smile in segment 3.